Enterprise Frontier Safeguards (EFS), in beta on Claude Platform, uses your own bucket and, optionally, your own customer-managed encryption key. Your own logs show who reaches an Amazon S3 bucket and that key: AWS CloudTrail for the bucket, and the key's audit log for the key. If a caller other than the expected ones turns up, contact your Anthropic account team.